**I'm new to this. I gave Claude Sonnet 5 a web search tool, but it often answers without touching it. Is there something I can write in the prompt to fix that?**

There is. Claude Sonnet 5 can be prompted toward more tool use if you spell out when a tool should be used and how to use it properly. When web search is the neglected tool, describe clearly both the reason to search and the way to do it. A prompt addition might look like this:

```text
Product prices change often, so your own knowledge may be out of date. When a user asks about a price, use web search first, include the product name in the query, and answer from the results.
```

This example gives the model a why, a when and a how.